Claude Opus 5.5 supplies a worked example of how a kept thinking block is counted on the Claude API.

| Request | Input tokens | Output tokens |
| --- | --- | --- |
| First | 64 | 505, of which 163 were hidden thinking |
| Follow-up | 583 | |

The follow-up input reflects the block at the length of the full thinking, even though that thinking was hidden.